**Someone pasted our Compliance Access Key into a public repo. What now, and how do I see what it was used for?**

Delete it right away; deletion applies on the next request. Then audit the Compliance API's Activity Feed for the key's use, and rotate every downstream credential that the key could reach. These same steps apply to a leaked Admin API key.

For the audit, narrow the Activity Feed (`GET /v1/compliance/activities`) with this query parameter:

```
activity_types[]=compliance_api_accessed
```

Matching on the specific key happens in your own client. Keep activities where `actor.type` is `api_actor` and `actor.api_key_id` equals the compromised key's ID. An empty result doesn't clear the key, because some Compliance API calls leave no activity.